An operations analyst, Ngozi, has fetched a customer's record from Anthropic and scans the outer keys for the country and the account reference. Neither is there, and she suspects they were never saved.

They sit one level down. In the example response of Get User Profile, a beta Claude API endpoint that returns the record of an entity a platform serves, these details are grouped in `external_user_details`:

```json
"external_user_details": {
  "account_status": "active",
  "country": "US",
  "email_hash": null,
  "entity_type": "business",
  "name_hash": null,
  "onboarded_at": "2024-11-02T08:15:00Z",
  "reference_id": "user_12345"
}
```

The object has seven fields in that example. Ngozi reads `country` and `reference_id` there, along with `account_status`, `entity_type` and the `onboarded_at` timestamp. The example leaves `email_hash` and `name_hash` null, so her report handles null values for those two.